**Glossary for keep-tail compaction on Claude Platform**

*Keep-tail compaction.* A way of shortening a conversation on the Messages API. The application sends only its older messages for summarization, then places the returned summary block in front of the recent turns, which go back to Claude word for word. The feature is in beta and is limited to select models.

*Beta header.* The switch that opens experimental features and new model capabilities on the Claude API before they join the standard API. Each feature names its own value, and keep-tail compaction requires `compact-2026-09-04`. The compaction request and the request that follows it both carry it.

*Cut point.* The position in the history that separates summarized messages from kept ones. No parameter sets it, so the application chooses it.

*Kept thinking.* Thinking blocks that live inside the kept turns. They matter when an application sends thinking blocks back on a model with preserved thinking. In that case their validity is conditional: it lasts only as long as the conditions for kept thinking are satisfied, and one of those conditions limits where the cut point may fall.

*Turn-boundary cut.* A cut placed after an assistant reply and before the `user` message that follows it. This position passes the condition about cut placement. It settles nothing about the remaining conditions, which must also hold.

*Platform list.* The set of models on which a given platform offers the beta. The sizes differ:

| Platform | Models listed |
| --- | --- |
| Claude API | 18 |
| Claude Models on Google Cloud (Google managed) | 17 |
| Microsoft Foundry (hosted on Anthropic) | 17 |
| Amazon Bedrock (bedrock-runtime) | 16 |
| Claude Platform on AWS | 14 |
| Amazon Bedrock | 11 |
| Microsoft Foundry (hosted on Azure) | 7 |